With a hackathon deadline close, a student's career-coaching chatbot resends an ever-longer conversation on every turn. He wants the smallest possible change that stops the API from reprocessing it.

Automatic prompt caching on the Claude Messages API is the easiest route: add `"cache_control": {"type": "ephemeral"}` at the top level of the request body. The system places the cache breakpoint on the last cacheable block and moves it forward as the conversation grows. In the Python SDK:

```python
client = anthropic.Anthropic()

response = client.messages.create(
    model="claude-opus-5-6",
    max_tokens=1024,
    cache_control={"type": "ephemeral"},
    system="You are a career coach.",
    messages=[{"role": "user", "content": "How should I prepare for an interview?"}],
)
```

The alternative is explicit cache breakpoints, where at least one `cache_control` goes on an individual content block for finer control over what gets cached. A prompt can define up to 4 of them.